**I've built a few video apps. With Zoom's Video SDK for web, am I right that the media stream has to be fetched after joining the session and not straight after init?**

Yes. The framework-integrations guide in the partner-built Zoom plugin, part of Anthropic's knowledge-work-plugins repository, says `getMediaStream()` is called only after `join()`. It gives one setup order that apps using `@zoom/videosdk` should always follow, whichever framework they are written in: create the client, initialize it, join the session, and then get the media stream.

```typescript
// Always follow this order:
const client = ZoomVideo.createClient();
await client.init(...);
await client.join(...);
const stream = client.getMediaStream(); // ONLY after join()
```

Both `init()` and `join()` are awaited, so each finishes before the next step begins.